An investment newsletter's developer has just started blocking certain uploads to Claude and wants proof that it works. Her first try with a text file showed nothing.

For file checks (in beta) in Inference hooks for Claude Enterprise, the test goes like this:

1. Once verdicts are being enforced, wait about a minute.
2. In a chat on claude.ai, upload one file that the AI security server's rules deny. Avoid plain text and code files, which might get no file check.
3. See the file refused, and confirm that the server's records show the deny.

Her choice of a text file may explain the empty result. If a suitable file still goes through, she should look at **Recent errors**, her rules, **Enforce verdicts**, **Mode**, **Requests inspected (%)** and **Who is inspected**. A **Mode** left on **Shadow mode**, for instance, means that a deny blocks nothing.